**Q: Swapped our model ID to `claude-opus-5-6`, changed nothing else, and every call returns a 400. The last item in `messages` is our own `assistant` text, "Dear customer,". Related?**

That last item is the cause. An `assistant` message that you write and place last in `messages` is called a prefill, and `claude-opus-5-6` rejects it with a 400 error. So does every model other than Claude 4.5 and earlier ones. Changing the API version won't help, because the Claude Messages API decides this by model. Remove the trailing `assistant` message so that `messages` ends with a `user` message, and describe the format that you want in the system prompt. Hand-written `assistant` messages earlier in the history can stay, since only one in the final position counts as a prefill.